# True or false: five claims about Claude's web search tool

**"Web search cannot be used with zero data retention."** False. Calls to `/v1/messages` with a `web_search` tool are eligible for zero data retention (ZDR), with restrictions that apply to Covered Models, and they are eligible for HIPAA readiness. Real-time search results are returned in the API response.

**"Every version of the tool has that eligibility out of the box."** False. From `web_search_20260209` onward, the tool is not eligible by default for Legacy ZDR, EFS ZDR or HIPAA readiness. The cause is dynamic filtering, the feature that lets Claude write and run code to filter search results before they enter the context window.

**"A developer on a newer version can disable dynamic filtering."** True. Add this property to the tool:

```json
"allowed_callers": ["direct"]
```

**"On Claude Models on Google Cloud (Google managed), dynamic filtering has to be turned off the same way."** False. That platform has no dynamic filtering to disable. Its Messages API supports web search on all models, and the only version it offers is the basic `web_search_20250305`.

**"An organization can look up its own web search rate limit."** True. The limit appears in the Claude Console on the Rate limits page, at https://platform.claude.com/spending/rate-limits. An organization that wants a higher limit contacts sales from that same page. When a search does exceed a rate limit, the Claude API still answers with a 200 response, and the `web_search_tool_result` block carries the error code `too_many_requests`.